From under 10 percent of runs to about 75 percent: that is how far the rate of consolidating duplicated code moved for Claude Fable 5.2 on small coding tasks after Anthropic added one line to the prompt. Developers who want duplicates pulled into a shared function, and the structure improved during the task, can get it by declaring the model the owner of the code. The line, known as the ownership sentence, is "You are the owner and long-term maintainer of this codebase, and its design is up to you."